**What `max_tokens` should go with a task budget at the top effort levels?**

At `xhigh` or `max` effort, set `max_tokens` to at least 64k. Effort is the Claude API setting for how deeply the model reasons about each step, and at those two levels Claude needs room to think and act within every individual request.

A generous task budget doesn't supply that room. The task budget (Messages API beta, header `task-budgets-2026-03-13`, supported models such as Claude Opus 5.6) is an advisory total for the full agentic loop, while `max_tokens` is a hard cap per request. A loop with plenty of budget left can still have a response cut off with `stop_reason: "max_tokens"` if the per-request cap is reached.